**`file_upload` on a remote browser**

`file_upload`, an off-by-default member of the beta browser toolset in the Claude Python and TypeScript SDKs, should stay off for a remote browser, one that doesn't share the SDK process's filesystem. The exception is a driver with its own `BetaFilePolicy` that checks upload paths where the browser runs. Such a policy vets the paths and document IDs of every upload and decides whether a download's path is shown to Claude. Downloads should be refused unless the browser's host has the confined download setup.